# Questions and answers: removing stored OAuth credentials in the MCP Inspector

The MCP Inspector keeps OAuth tokens for remote MCP servers on disk, shared among its web client, terminal interface (TUI) and command-line client (CLI).

**Must I connect to a server before clearing its credentials in the web client?**
No. A server with stored credentials gets a **Clear OAuth** button on its card in the server list whether or not it is connected. A **Clear OAuth** icon also sits in the header next to **Disconnect**. Both ask you to confirm.

**Is the clear purely local?**
In the web client and the TUI it normally is not. Clearing there also revokes the grant, the access approved at the authorization server, through RFC 7009 token revocation. Switching off the server's **Revoke tokens on clear** setting prevents that. A token bound to a different issuer than the revocation endpoint's is likewise cleared without revocation.

**What does `mcpdo` offer?**
Running `mcpdo auth/clear` clears stored OAuth state:

```bash
mcpdo auth/clear
```

**How do I start over from the CLI?**
Pass `--relogin`. It throws away the stored auth for the server URL before connecting, revokes the grant and begins a new login. It works for HTTP/SSE only, and `--no-revoke` skips the revocation step.

**How can I see what is stored before I remove anything?**
The CLI's `--list-stored-auth` flag reports what is on disk: the path of the state file (`oauthStatePath`) and the server URLs with stored auth (`storedServerUrls`). It exits without connecting.